# Five mistaken beliefs about Claude prompt caching

Prompt caching lets the Claude Messages API resume from a previously processed prompt prefix. A cache breakpoint is a `cache_control` parameter that marks where a cached prefix ends.

**"Every extra breakpoint adds a fee."** Breakpoints are free. A prompt may define as many as 4, and the bill follows the amount of content written to and read from the cache, whatever the number of markers.

**"The five minutes begin once Claude finishes answering."** They begin when the request that writes or reads the entry starts. Generation time is spent out of the lifetime, so a follow-up gets the lifetime minus however long the response took.

**"I can flush the cache after a deploy."** No manual clear exists. A cached prefix expires on its own after at least 5 minutes of inactivity. Once an entry passes its minimum lifetime (5 minutes standard, 1 hour extended), it is deleted promptly, though not immediately.

**"`input_tokens` tells me how big my prompt was."** With caching on, that field holds only the uncached tokens after the last breakpoint. A 50-token question asked against a cached 200k-token document reports `input_tokens` of 50, `cache_read_input_tokens` of 200,000 and `cache_creation_input_tokens` of 0. The real input, which matters for cost and rate limit usage, is their sum: 200,050 tokens.

**"If another company sends the same prompt, we share an entry."** Caches never cross organization boundaries, even for identical prompts, and some platforms also isolate them by workspace inside an organization. The cache key is a cryptographic hash of the prompt up to the cache control point, so only a request with an identical prompt can reach a given entry.